**Troubleshooting custom visuals in Claude chat and Cowork**

Custom visuals are charts, diagrams and interactive visuals that Claude renders inline in a response. The feature is in beta.

**Claude answered in text when you wanted a visual.** During the beta, Claude may not always choose to generate a visual when you expect one, and quality and complexity vary. Rephrase the request so it names the visual: "show me a diagram of how this works" or "chart this for me."

**Nothing renders on your phone.** Claude for iOS and Claude for Android do not render custom visuals. Use Claude on web or desktop, where all users have the feature in both chat and Cowork.

**The recipient of a shared chat cannot see the visual.** Two conditions apply to the person opening the chat: they must be on web or desktop, and they must be logged in.

**A Cowork visual does not appear through a share link.** This is expected. Cowork sessions run locally, so their visuals do not render for other people via a share link.

**Clicking inside a visual in Cowork sends no follow-up.** In chat, a click inside a visual sends Claude a follow-up prompt, for example "drill into Q3." Cowork does not have that shortcut yet. Type the follow-up question instead.

**You cannot find a saved copy of an earlier visual.** Custom visuals are ephemeral by default. They live inline in Claude's response and are not saved automatically or separately as the conversation moves on, so a copy exists only if you chose to keep the visual.